**A result you didn't send, or a terminated thread (Managed Agents)**

Your client may be about to execute a custom tool for a Claude Managed Agents session and notice that the call already shows a result, one that didn't come from this client. It may instead see that the thread that made the call has terminated. Either observation means the same thing, and the right response is to skip the call and leave the tool unrun. The `agent.custom_tool_use` request in both cases is a closed call.